An in-house attorney is called into an urgent negotiation while answering setup questions for the commercial-legal plugin from anthropics/claude-for-legal. He can stop without losing his answers by saying "pause", "stop" or "let me come back to this", an option the cold-start-interview skill has Claude mention up front. Claude then writes a partial configuration to `~/.claude/plugins/config/claude-for-legal/commercial-legal/CLAUDE.md` with this comment at the top, where the bracket holds the section he stopped in:

```
<!-- SETUP PAUSED AT: [section name] — run /commercial-legal:cold-start-interview to resume -->
```

Fields he has not answered yet get `[PENDING]` markers. These are distinct from `[PLACEHOLDER]`, the marker found in a template that has not been filled in. Running the command named in the comment later picks up where he left off.